**Do I have to leave message threads just because one async tool is busy?**

*The thread compacted while a crawl was running. I'd rather stay on threads.*

You leave temporarily. A Claude API thread started from the `compaction` block keeps no record of running calls and can't accept their later results, even if you add the call's turns after the block.

So skip the create request. Send the full conversation without `thread`, still including the threshold compaction (beta) edit `compact_20260112`, with the earlier messages first and the block after them. Carry on like that until a later `compaction` block has a summary and no call is running at it. From that block you can create a new thread and continue from its first response `id`.